To pull daily Claude Code metrics through the Claude Code Analytics API, a developer needs a key from someone with the organization admin role. The admin opens platform.claude.com/keys/admin-keys, the Admin keys page of the Claude Console, and creates the key there. The result starts with `sk-ant-admin01-` and is known as a Console Admin API key.